**Code sessions that no longer start on a managed computer**

An administrator manages Claude through claude.ai admin settings. After an update, a researcher reports that local Code sessions won't start and her saved SSH password is no longer offered.

Breaking changes in Claude Desktop v3.1623.0 (2026-10-20) made the computer's own Claude Code managed settings count too, where claude.ai admin settings apply:

- `disableDesktopLocalSessions` stops Code sessions on that computer from starting or resuming. Sessions already running continue. The text "true" works like the boolean; earlier versions ignored the text.
- `disableSshSavedPasswords` keeps passwords already saved but stops offering or using them.
- A managed-settings file that fails to load keeps local Code sessions from starting or resuming until it is fixed.

The administrator opens that computer's managed-settings file, checks that it loads, and looks for both keys.